"Control," in the Claude for Legal Individual Contributor License Agreement v2.2 with Anthropic, PBC, has three alternative meanings. The first is the power, direct or indirect, to cause the direction or management of an entity, whether by contract or otherwise. The second is ownership of fifty percent (50%) or more of the outstanding shares. The third is beneficial ownership of the entity. The term determines which related legal entities are considered a single Contributor.